An aquarium's exhibit-label writer has been given an Azure identity, yet its developer cannot tell where the app collects the token or what to ask for. With Workload Identity Federation (WIF), an Azure workload trades a Microsoft Entra token for a short-lived Anthropic access token to the Claude API, and the Entra token comes from an endpoint local to the hosting platform.

On VMs and VM Scale Sets, that endpoint is Azure Instance Metadata Service (IMDS). On App Service, Functions and Container Apps, it is the `IDENTITY_ENDPOINT` service, and IMDS is unreachable. In both cases the `resource` parameter is `api://<APP_ID>`, as in this Python fragment for IMDS:

```python
AUDIENCE = "api://<APP_ID>"
params = {"api-version": "2018-02-01", "resource": AUDIENCE}
```

Replace `<APP_ID>` with the client ID of the app registration created to represent the Claude API audience in the tenant.